**Q: Who decides where MCP transports go next? I have a proposal that touches the transport layer.**

The Transports working group of the Model Context Protocol (MCP) is the one to approach. It works on evolving transport bindings, and its focus extends to transport-adjacent protocol architecture, so ideas that sit close to the transport layer can be relevant too. Kurtis Van Gent and Shaun Smith lead the group, and its Discord channel is `#transports-wg`. The group's charter sets its exact scope, leads, and operations, so the charter is what determines whether your proposal falls within the group's work.